**Retrieval-Augmented Generation in five steps**

RAG (Retrieval-Augmented Generation) retrieves the parts of a document that are relevant to a question so that they can serve as context for a language model. The Claude Academy course "Claude with Amazon Bedrock" implements the workflow in Python, using a sample report, as a sequence of five steps:

1. Chunk the text by section.
2. Generate an embedding for each chunk.
3. Store the embeddings in a vector database.
4. Generate an embedding for the user's query.
5. Search the vector database and retrieve the relevant chunks.

An embedding is a numerical vector that represents a piece of text. The vector database that holds these vectors is built from scratch in the course as a custom class named `VectorIndex`. It has two jobs: it stores embeddings, through the `add_vector` method, and it performs similarity searches, through the `search` method.

Two ideas determine whether the retrieved results are usable. The first concerns what goes into the database. Each embedding should be stored together with the original text of its chunk. A store that holds only vectors hands back arrays of numbers, and those are of no use for generating a response. When the source text is stored as well, a retrieved chunk can go straight to the language model as context.

The second idea concerns how to read the scores. The course's search reports cosine distance, for which a smaller number means greater similarity. A chunk at a lower distance is a better match to the user's query, so the distance shows how confident the system is that a given result is relevant.